Tomás built a Python assistant for a veterinary clinic that looks up appointments through tools. To cover the long wait, he rotates canned messages on a timer, and they rarely match what Claude is actually doing. He wants real progress without rewriting his loop.

The change belongs at one spot in his Messages API tool loop, the point where it sends its request. There he swaps the call that returns a finished response for the one that streams it:

```python
# Before
client.messages.create(...)

# After
client.messages.stream(...)
```

The response then arrives as a series of small events, and a tool call reveals the tool's name before its input. This pattern comes from a Claude Academy lesson recorded in September 2026, whose code uses Claude Sonnet 5 (`claude-sonnet-5`). Results may differ on newer models.